**Bucket's ready on GCS. What values turn on Files, and do resources change?** *Self-hosted Claude Managed Agents, Kubernetes.*

Name the store under `server.config.files.store` in the server values file and give the server 1 GiB more memory. Starting from the chart's default memory, that looks like this:

```yaml
server:
  resources:
    requests: {memory: 2560Mi}
    limits: {memory: 7Gi}
  config:
    files:
      store: {backend: gcs, gcs: {bucket: <bucket>}}
```

Amazon S3 takes `{backend: s3, s3: {bucket: <bucket>, region: <region>}}`, and Azure Blob Storage takes `{backend: azure, azure: {account: <account>, container: <container>}}`. Then apply the change. If you've already customized memory, add the 1 GiB to your own figures. The Files API is in preview on self-hosted servers.